**The `Cross-matter context:` flag when on**

Setting `Cross-matter context:` to `on` in the practice-level CLAUDE.md of the ip-legal plugin, from Anthropic's claude-for-legal repository, does not open every client folder automatically. The matter-workspace skill says a skill may then read files across matter folders only when the user explicitly asks, for example: "show me every enforcement letter we've sent on this mark across matters". Without such a request, the default remains to load only the active matter, the one currently selected.